The pair of web tools in self-hosted Claude Managed Agents consists of `web_search`, which runs searches on the web, and `web_fetch`, which reads pages. Both do their work through the inference provider that the server uses. A self-hosted server ships with them off, so agents can't use either one until the operator enables them. After that, search queries and fetched URLs can carry text from a session to the provider's search service and to the sites an agent reads.